**Q: New to this. I reached my limit, and Claude Code offered to continue with API credits. If I say yes, is that part of my Pro subscription?**

No. Accepting means that your usage is billed at standard API rates, which are distinct from Pro, Max, and Ultra plan pricing. If auto-reload is enabled in your Claude Console account, more credits will also be added automatically when the balance runs low. The billing decision stays with you. To remain strictly within your plan's allocation, decline the API credit option when Claude Code presents it and let your usage period reset before you continue. Running `/status` in Claude Code shows how much of the allocation remains.